# Pre-flight checklist: getting a cloud session's branch with `claude --teleport` over SSH

Claude Code's `claude --teleport` command brings a cloud session, one that runs on cloud infrastructure, into your terminal. Claude confirms that you're in the right repository and loads the conversation. The session's git branch comes along only if the teleport requirements hold, and SSH remotes add a complication. Go through this list first.

- [ ] **The branch is on the remote.** The cloud session's branch must have been pushed.
- [ ] **The checkout is the session's repository.** A fork won't be accepted.
- [ ] **The working tree is clean.** Commit now, or stash when Teleport prompts you.
- [ ] **The account matches.** Use the claude.ai account that the cloud session ran under.
- [ ] **The SSH key is loaded into `ssh-agent`.** This avoids a key passphrase prompt.
- [ ] **The SSH host is already recorded.** One manual fetch takes care of it.

```bash
git fetch
claude --teleport
```

The last two items matter because the fetch that teleport runs for the branch never waits for you to type anything. Whenever git or ssh would request a password, a key passphrase, or approval of a new SSH host, the fetch fails instead. In that state the checkout works only when your local clone has the branch already. The `ssh-agent` and `git fetch` steps address the passphrase and new-host cases.

Should the command print `was not checked out`, first stop whatever commands Claude is still running in your checkout. Next, take the git commands that teleport printed and run them yourself in your own terminal.